**SEP-2567 on stdio servers and process lifetime**

SEP-2567, the proposal created 2026-03-11 to remove sessions from the Model Context Protocol (MCP), accounts for servers that seemed to use session state successfully. It observed that these were usually servers on the stdio transport, and that they were relying on the lifetime of their process. Process lifetime is a property of the transport rather than of the protocol, so such servers were typically not depending on the MCP session itself.